**Where on the Anthropic client do I enter my observability platform's address for traces? I assumed the SDK uploads its spans itself.**

That address belongs in your OpenTelemetry exporter. The Anthropic SDK emits spans inside your application, and your application's exporter is what sends them on to your observability platform.

If you started with a console exporter to view spans locally, swap it for an OTLP exporter that points to your platform. The SDK keeps using the tracer provider that your application registers (the object that creates spans and passes them to the exporter), so your Claude calls need no edits. The exporter setup depends on your language, and the OpenTelemetry docs cover it for Python, TypeScript, .NET, Go, Java, PHP, Ruby and Rust.